**I deleted the MDM settings for our Claude Cowork EDR sensor, so it's uninstalled now, isn't it?**

That isn't what removal does. Taking away the mobile device management (MDM) settings leaves in place any endpoint detection and response (EDR) sensor that was already installed in the Cowork virtual machine (VM). The effect comes later: Claude no longer runs the sensor package at subsequent VM starts. Don't treat deleting the settings as an uninstall. This behavior applies to the EDR integration for Claude Cowork on Claude Desktop, in beta for Team and Enterprise plans.